**Q: On `claude_code_user_plugins_updated`, a null `previous_value` means the plugin was newly added, right?**

Not necessarily. This Compliance API activity, returned by `GET /v1/compliance/activities` when a user's Claude Code plugin selections change, uses `new_value` and `previous_value` to report the targeted plugin's new and previous enabled state when a single plugin's state changed. `previous_value` is null in two situations: the plugin did not previously exist, or multiple plugins changed in the update. A null therefore cannot prove on its own that the plugin is new. For the size of the change, read `keys_written_count` (selections added or whose enabled state changed) and `keys_deleted_count` (selections removed) on the same activity.